**Compaction and `/clear` on Remote Control devices**

Remote Control mirrors a local Claude Code terminal conversation on connected devices, such as claude.ai/code or the Claude app, as it happens. The mirroring covers more than ordinary messages. While Claude Code compacts the conversation, connected devices show the progress, and afterward they show the point where the conversation was compacted. Running `/clear` resets the conversation on the connected devices as well as in the terminal.